**Q: I'm reviewing a module and want the whole schema in my head. Beyond the name, what can I set on `anthropic_beta_memory_store`, and what can I only read?**

The Anthropic Terraform provider's `anthropic_beta_memory_store` resource, which manages a workspace-scoped container for agent memories, has four optional arguments alongside the required `name`:

- `betas` (List of String)
- `deletion_protection` (Boolean)
- `description` (String)
- `metadata` (Map of String)

Four more attributes are read-only, and all of them are Strings: `archived_at`, `created_at`, `id` and `updated_at`. The `id` is the store's unique ID, while the other three report, in RFC 3339, when the store was archived, created and last changed.